A green "verified" badge is planned for a cookbook publisher's viewer of cloud Claude sessions, to appear beside connector text. The draft rule awards it to anything under a `[Text from file ...]` line.

That rule is too generous, because a tool can return text that looks like one of these entries. Compliance API remote session transcripts (Claude Enterprise only) allow a real check in one direction, for text sent to a connector:

1. Take an untruncated entry. Passing `tool_result_max_bytes=-1` returns more than the 10,000-byte default.
2. Drop its first line, `[Text from file sha256:<hash>:<path>]`.
3. Compute the SHA-256 hash of the remaining UTF-8 text.
4. Compare it with the hash in the `tool_use` block's `input`.

A match confirms the sent text. Connector results saved to a file, headed `[Text from file <path>]`, have no hash to check, so they should carry no badge.